**A date bug rewritten as a commit message**

A developer's plain note, "Fixed bug where dates displayed incorrectly in reports," should come out as this message:

```
fix(reports): correct date formatting in timezone conversion

Use UTC timestamps consistently across report generation
```

An Agent Skill on Claude Platform teaches Claude the conversion by showing that pair along with two others, one on JWT authentication and one on dependency updates and error handling. Afterward it states the style outright: type(scope): brief description, then detailed explanation. The Skill's heading is "Commit message format," and it illustrates the examples pattern.